**Building the user message for a Bedrock request: Go versus Java**

*My clients are already configured for Bedrock in both languages. Does Go have something like Java's `addUserMessage`?*

Go composes the message from two helpers, wrapping `anthropic.NewTextBlock` in `anthropic.NewUserMessage`. For Claude Opus 4.6 on Amazon Bedrock's US regional endpoint:

```go
message, _ := client.Messages.New(context.Background(), anthropic.MessageNewParams{
	Model:     "us.anthropic.claude-opus-4-6-v1",
	MaxTokens: 256,
	Messages: []anthropic.MessageParam{
		anthropic.NewUserMessage(anthropic.NewTextBlock("Hello, world")),
	},
})
```

Java chains everything on a builder:

```java
var message = client.messages().create(
    MessageCreateParams.builder()
        .model("us.anthropic.claude-opus-4-6-v1")
        .maxTokens(256)
        .addUserMessage("Hello, world")
        .build());
```

Send either request to a region that `us.` covers, such as `us-west-2`. Keep both SDKs pinned at your current versions, since models numbered 4.6 or lower don't support the latest default API version, `2026-10-21`, on Bedrock.